**`Authorization: Bearer` on the legacy cost report**

The `Authorization` header carries the API key in Anthropic's curl example for `GET /v1/organizations/analytics/cost_report`, the Claude API's legacy Get Cost Over Time report. Its value is the word `Bearer` followed by the key, read from the `ANTHROPIC_API_KEY` environment variable:

```bash
curl -G https://api.anthropic.com/v1/organizations/analytics/cost_report \
    -H 'anthropic-version: 2026-10-21' \
    -H "Authorization: Bearer $ANTHROPIC_API_KEY" \
    -d 'starting_at=2026-09-01T00:00:00Z'
```

Two conditions come with the header. The key needs the `read:analytics` scope, and the organization has to be on a Claude Enterprise plan. For new integrations, `GET /v1/organizations/analytics/cost` is the recommended endpoint.